A retired bus driver inherits his daughter's old iPhone and wants Claude on it to help plan a vegetable garden. The phone sat in a drawer for a long time and still runs iOS 17. Before he tries anything, he asks whether it is recent enough.

Claude for iOS, Anthropic's Claude app in the App Store, supports iOS version 18.0 and above. A phone on iOS 17 falls below that minimum, and an unsupported iOS version is one reason the app may not appear in the App Store at all.

Once the phone is running iOS 18.0 or later, it meets the version requirement. He can then search the App Store for "Claude by Anthropic" and select "Get" on the listing. If it is still missing, the device or his region may be unsupported.